**Name of the Claude feature for using a key from our own cloud account?**

*Our keys already live in our cloud, and we'd like Claude's stored data encrypted with one of them. What should I search for?*

Search for customer-managed encryption keys, abbreviated CMEK. You create a key in your own AWS KMS, Google Cloud KMS, or Azure Key Vault, and Anthropic encrypts certain data at rest with it.

Control of the key remains with you in three concrete ways: you can rotate it, you can audit how it's used, and you can remove Anthropic's access to it.

Pay attention to the word "certain." Depending on the product you use, some data stays under Anthropic's own key, so check the coverage for Claude Platform or Claude Enterprise before you commit.